**Q: What did Ripple use Claude Managed Agents for Amazon Bedrock for, and how long did it take?**

A: Ripple, an early access customer, said it is integrating AI agents into its engineering workflows to accelerate software development while maintaining control over security and approvals. In Anthropic's public preview announcement, Ripple reported: "With Claude Managed Agents for Amazon Bedrock, we were able to move from initial testing to running scheduled release and post-deployment review agents in a matter of days." The timeline is Ripple's own account. The service it used is operated by AWS and lets Bedrock customers build autonomous agents with Claude.